# Design note: where a team keeps its Claude customizations

**Context.** Our team uses Claude Code and also runs a TypeScript agent built on the Claude Agent SDK against the same repository. We need to decide which instructions are shared and which stay personal.

**Project conventions go in CLAUDE.md.** This project-instructions file suits shared rules for three reasons: it carries over to all sessions in the project, git distributes it to everyone, and it is found automatically without edits to agent code. The agent must never pass an empty `settingSources` array, because CLAUDE.md is then skipped.

**The agent combines the preset with project settings.** The `claude_code` preset supplies Claude Code's coding-agent prompt, and the `"project"` setting source loads our CLAUDE.md:

```typescript
import { query } from "@anthropic-ai/claude-agent-sdk";

const messages = [];

for await (const message of query({
  prompt: "Add a new React component for user profiles",
  options: {
    systemPrompt: { type: "preset", preset: "claude_code" },
    settingSources: ["project"]
  }
})) {
  messages.push(message);
}
```

**Personas go in output styles.** An output style is a markdown file of saved instructions that changes Claude's role, tone, and output format. Styles meant for the whole team are project-level: they sit in `.claude/output-styles/` inside the repository and get committed. A developer who wants a personal style in every project saves it at user level, under `~/.claude/output-styles/`.

**Activation is a separate step.** After a style has been created, it still has to be activated. For the settings route, set the `outputStyle` key in `.claude/settings.local.json`.